**When eval cases stop telling you anything**

An eval case for a Claude Code agent (a task prompt with pass or fail checks) can lose its value over time. Models get better, and a case that once discriminated no longer does. The remedy is to keep adding cases, drawn from what ongoing monitoring turns up. For this reason Claude Academy's AI-native SDLC playbook says that an agent's evals should be seen as a live suite.